**How to get Claude Code's WebFetch working on a restricted or busy network**

Use these steps when WebFetch, Claude Code's page-fetching tool, returns a safety-check message where you expected page content.

1. **Know the dependency.** WebFetch contacts `api.anthropic.com` ahead of each page request, passing the URL's hostname so that it can be tested against Anthropic's domain safety blocklist. When that test can't be completed, the domain's safety is unconfirmed and WebFetch declines to load the page.

2. **Read the tool result.** An incomplete check yields either an `Unable to verify if domain ... is safe to fetch` message or a `rate-limited` message.

3. **For `Unable to verify`, look at network access.** The check request failed, timed out, or received another error status. If `api.anthropic.com` is blocked on your network, allowlist it. Skipping the check with `skipWebFetchPreflight: true` in settings is the alternative.

4. **For `rate-limited`, look at volume.** The endpoint replied with HTTP `429` because too many domain checks came from your network. That limit is shared and may stay used up for minutes. The message directs Claude to proceed without the page, not to retry in a loop or sleep through the limit, and to stop if a single later attempt is rate-limited as well.

5. **If rate limiting keeps recurring, skip the check.** For networks whose sessions hit the limit often, the same setting, `skipWebFetchPreflight: true`, skips the check.

6. **Fetch again after a fix.** Failed checks aren't cached by Claude Code. After you allowlist `api.anthropic.com`, for example, asking Claude to fetch the same domain runs the check afresh.